A systems administrator at a regional college batches vendor fixes and installs them during term breaks. He has always assumed that a few weeks between a fix being released and being applied is tolerable, and asks whether that still holds.

Anthropic's first recommendation in "Preparing your security program for AI-accelerated offense" is "Close your patch gap," and its reasoning challenges his assumption. Anthropic says AI models are very effective at recognizing the signatures of known, already-patched vulnerabilities in systems that have not yet been updated. It adds that reversing a patch into a working exploit is exactly the kind of mechanical analysis at which these models excel.

The consequence, according to Anthropic, is that the window between a patch being published and an exploit becoming available is shrinking. For the administrator, closing the gap means installing fixes sooner than the next term break.